**Editing Claude Tag channel settings from the command line**

To change a Slack channel's Claude Tag settings from a terminal, send a JSON body to `api.anthropic.com` with four headers: the content type, the API version, the Claude Tag beta value and a bearer `Authorization` header carrying the API key.

```bash
curl https://api.anthropic.com/v1/organizations/claude_tag/slack_channels/$ID -H 'Content-Type: application/json' -H 'anthropic-version: 2026-10-21' -H 'anthropic-beta: experimental-claude-tag-2026-10-21' -H "Authorization: Bearer $ANTHROPIC_API_KEY" -d '{"settings": {}}'
```

Set `$ID` to the channel's `slch_` identifier first. The command invokes the Claude API's beta Update Slack Channel endpoint.